"We can only get in after 6" is a passing constraint that drives cost yet never shows up in a scope list. "I'll need to run it by the board" reveals who actually decides, which alters timeline and follow-up. "Last time we paid around 8" is a budget signal. Two more items complete a list of five: the customer's direct quotes about what they want, reused so they recognize their phrasing and feel heard, and their complaints about the previous vendor, which the proposal should quietly address. Claude is told to search call transcripts for all five by the proposal-builder skill in Anthropic's Small Business plugin.